**Questions and answers about OnlyFonts in the Claude marketplace**

*Who makes OnlyFonts?*
The Claude marketplace listing credits the plugin to "system operator". The credit line reads "Made by system operator".

*Does the plugin carry a verification mark?*
Yes. OnlyFonts is marked "Anthropic verified" on its listing. Anthropic's name appears in that mark, while the maker credit goes to system operator.

*What kind of product is it?*
OnlyFonts is a plugin about fonts, and its page sits under the plugins path of the marketplace on claude.com.

*What does a person get from it?*
According to its listing, the plugin supplies fonts along with the CSS needed to use them. CSS (Cascading Style Sheets) is the language that sets the appearance of web pages, and choosing a font for text is one of its jobs.

*How are the fonts described in terms of cost and licensing?*
They are described as free and as openly licensed. The exact wording of the summary is "Free, openly licensed fonts and the CSS to use them."

*Where is the listing found?*
The address of the OnlyFonts page is https://claude.com/marketplace/plugins/onlyfonts.